Social posts, emails and graphics covering the next 30 days are the eventual output of a sample boutique's content brief, but they are generated only after the owner has signed off on it. The owner is asked, "Does this feel right? Anything to adjust?", and approval is the condition for handing the brief to the `social-content-engine` skill. That order, owner review followed by hand-off, is set out under "Next steps" in the retail boutique example for the content-strategy skill of Anthropic's Small Business plugin.